For a Rust service that needs to reach the Claude API, Anthropic ships a library where requests are built as typed values, responses arrive as typed values, and every call is awaited asynchronously. That library is the Anthropic Rust SDK, currently a beta whose pre-1.0 minor versions may break existing code. Installing it means running `cargo add anthropic` inside the project.